"Claude in Microsoft Foundry: Building agents for production" includes a lesson on running Claude deployments once they are in production. The on-demand webinar, hosted on claude.com, covers how to apply three kinds of controls, namely governance, observability and cost controls, in order to manage production deployments at scale. It is intended for developers and architects past the experimentation stage who are taking a Claude-powered agent to production on Azure.